**Q: Quick check: for the Zoom plugin's Android Meeting SDK example, I should keep the meeting number as a digits-only string. Yes?**

Yes. One of the three guardrails in the Android Join/Start Pattern reads, "Normalize meeting identifiers as strings of digits." That gives both the type, a string, and the content, digits. The rule connects to the attendee join flow in the same document, where the app executes the join with a normalized meeting number plus the passcode. The pattern is an example in the Meeting SDK skill of the partner-built Zoom plugin, in Anthropic's knowledge-work-plugins GitHub repository.